In Anthropic's small-business plugin, an artifact is an HTML page that a skill builds, and the plugin's style guide says not every run needs one. A skill builds it when the owner will refer back to the output, print it, hand it to someone else or paste from it, as with a dashboard, a call sheet, a checklist or recommendations containing text to copy. A single number or one-line answer gets no page. The artifact is additive, never a replacement, so the short answer still appears in chat.